**Q: We set the proxy for the whole PC through Windows policy. Why do `pip` commands in Claude Desktop on 3P tasks ignore it?**

Those commands run in the sandboxed shell, the isolated environment for task commands, and on Windows that shell follows only the user's own proxy settings. For it to use a proxy that policy sets for the whole PC, pin the proxy from managed configuration.

Add a `REG_SZ` value named `egressProxyUrl` under `HKLM\SOFTWARE\Policies\Claude`, set to a URL such as `http://proxy.example.com:8080`. Use `HKCU\SOFTWARE\Policies\Claude` if the rest of your registry policy is there; the app ignores `HKCU` policy when machine policy is present. Quit and reopen Claude Desktop, which reads the key once at launch. Pinning requires version 1.44121.1 or later.